**Locating an agent's tool permission policy**

The permission policy `{"type": "always_ask"}` appears in the sample output of `GET /v1/agents`, the List Agents endpoint in the Managed Agents beta of the Claude API. It is the value of `permission_policy`, which sits next to `enabled` inside `default_config`. That object and a sibling `configs` array belong to an element of the agent's `tools` array, a toolset whose `type` is `agent_toolset_20260401`.

```json
{
  "type": "agent_toolset_20260401",
  "configs": [],
  "default_config": {"enabled": true, "permission_policy": {"type": "always_ask"}}
}
```